**Does the Managed Agents outcome grader have web access?**

*Q: My agent has `web_search` and `web_fetch` turned on, and I use outcomes. I figured the grader inherits those tools and could open the links in the agent's work to verify them. True?*

That assumption is wrong. The outcome grader in Claude Managed Agents runs without `web_search` and without `web_fetch`. Enabling those tools on your agent does not give them to the grader, and adding hosts to an `allowed_domains` list doesn't change it either, since the grader has no web tool for the list to govern.

Plan around that limit: don't count on the grader to search for a fact or fetch a URL with these tools. Your agent's own use of the web tools continues under the settings you configured.